Root cause to pull request in hours, and GPU-spec recommendations in minutes, is the pace at which Deepgram supports its top accounts, including Anthropic. The system behind it has an Opus-class agent read each problem and launch read-only Sonnet-class workers in parallel across Slack, DevRev, Notion, GitHub and Asana, producing a diagnosis plus draft handoffs and customer replies. A human must approve whatever is sent or changed. Deepgram engineer Jake built this multi-agent system with Claude Code, and it is called Deephive.